**No audit scope on my key. Any other route to an attestation's author?** *Talking about Security posture attestations in the Compliance API.*

There is a second route. An Enterprise Admin API key reads who made a Security posture attestation if it holds either of these:

- `read:org_audit`, the read-only scope for security audits
- both `read:compliance_user_data` and `read:compliance_org_data`

The second option needs the pair; either Compliance API scope alone doesn't qualify. An organization owner can select those two on a key for their own organization, while `read:org_audit` is limited to the primary owner. Compliance API scopes work only while the Compliance API is on. With either route, the key reads the author only where the endpoint returns that information for the organization.